**Timeline: one run of a program built on the Zoom Meeting SDK for Windows**

The example `main()` in the Windows Meeting SDK skill of the partner-built Zoom plugin for Claude follows a fixed order. The stages below trace it and add the skill's advice on video and meeting features where it applies.

1. **COM starts.** The first call is `CoInitialize(NULL)`.
2. **Setup runs.** `LoadConfig()` loads the configuration, and `InitMeetingSDK()` initializes the SDK.
3. **The SDK authenticates.** `AuthenticateSDK(sdk_jwt)` passes a JWT. When authentication fails, the skill advises checking the JWT token and the error codes.
4. **The Windows message loop runs.** This loop retrieves and dispatches Windows messages until the program is told to exit, and the SDK's callbacks depend on it.
5. **Shutdown follows.** `CleanSDK()` cleans up the SDK, and `CoUninitialize()` is called before `main()` returns.

Raw video capture has an ordering rule of its own. If no video frames are received, the skill's answer is that `StartRawRecording()` must be called first.

Adding a meeting feature also follows a sequence, which the skill presents as a universal pattern that works for all features. The code first gets the feature's controller, a singleton, from the meeting service. Next it implements the controller's event listener, following the observer pattern, with all required methods. Last, it registers the listener through `SetEvent()` and calls the controller's methods.

Several examples that the skill lists concentrate on a single feature. ChatDemo is for in-meeting chat, BreakoutDemo is for managing breakout rooms, CaptionDemo is for closed caption and live transcription, and LocalRecording is for local MP4 recording.